**Import block written. Straight to apply?**

*Terse version: `import` block is in place for an Anthropic resource, no resource block yet. What do I run, in what order?*

Don't apply yet. With the Anthropic Terraform provider, first let Terraform write the resource block:

```bash
terraform plan -generate-config-out=generated.tf
```

The file it produces is incomplete. Secrets and skill files can't be imported, and URLs come out as `null` because they are sensitive. Open `generated.tf` and add whichever of those values your imported resources need.

Once the file is filled in, run `terraform plan` to check the result. Then run `terraform apply`, which is the step that finishes the import.